A server error in the `5xx` range, a response that never arrived, or an error that might stem from your own retry can each leave you unsure whether Claude Platform's Plugins API kept your files. No endpoint of this API accepts an `Idempotency-Key`, so repeating an upload can store the same files twice, and a single version cannot be deleted. The remedy is to find out whether the upload was stored. Choose the procedure by endpoint, since Create a plugin and Create a version are checked in different ways.